**Q: Claude drafted our protocol, and now I'm wondering whether our enrollment rules are tighter than other studies'. Can it check that?**

It can, as a follow-up to the clinical trial protocol draft. With the Clinical Trials connector, which searches ClinicalTrials.gov, Claude can read each trial's full eligibility criteria. Send a prompt such as:

```
Compare our eligibility criteria with those of the similar trials you found. Show where ours are stricter, and cite each trial's NCT number.
```

The comparison draws on the similar trials Claude already found while working on the protocol. Asking for each NCT number ties every comparison to a specific trial, so your team can trace the finding back to its source.